The connector URL for an MCP server behind a Claude Enterprise MCP tunnel is the server's tunnel hostname plus its path. For a connector that uses **Tunnel OAuth configuration**, the setting that stores OAuth URLs, give an Owner that URL together with the authentication settings to choose, any OAuth client ID and the endpoint values. Check them first, since they can't be edited after the connector is added. A correction requires removing the connector and adding it again, and removal makes each member connect again.